**Change requests against an engineering lead's config, and the edit each one needs**

A maintainer keeps a coordinator agent on Claude Managed Agents (beta, Python SDK) that delegates to a concurrency reviewer and a test writer, both created earlier as `reviewer` and `test_writer`. Four requests arrived.

**"We want more than one review per change."** No new agent is needed. The reviewer stays on the roster once, and the lead spawns it in several threads, each with its own context. Because the lead picks whom to spawn from names and descriptions, add this to the reviewer's `description`: "Spawn several on the same change for independent reviews."

**"Large changes outgrow three reviewers."** Give the lead's `system` prompt a threshold: "When the change touches more files than three reviewers can cover, start a workflow run that gives each file to a Concurrency reviewer instead." A workflow run suits work with many pieces. List `reviewer.id` alone under `workflows.predefined_agents`, since the rule hands files to no one else.

**"The lead should be able to split off a separate change."** Put `{"type": "self"}` in `subagents.predefined_agents`, which allows a copy of the lead beside the specialists, and end the lead's `description` with "A copy can be spawned to own one independent change."

**"Use our vetted agents and no others."** Set `"inline_agents": {"type": "disabled"}` in both blocks.

After all four edits, the lead's argument reads:

```python
multiagent={
    "type": "multiagent_20261001",
    "subagents": {
        "type": "enabled",
        "predefined_agents": [reviewer.id, test_writer.id, {"type": "self"}],
        "inline_agents": {"type": "disabled"},
    },
    "workflows": {
        "type": "enabled",
        "predefined_agents": [reviewer.id],
        "inline_agents": {"type": "disabled"},
    },
}
```

Both blocks carry the same three keys and differ only in which agents they list.